Two hours is the lifetime given to Zoom Video SDK tokens in one example: the expiration `exp` equals `iat + 60 * 60 * 2`, and the issue time `iat` equals `Math.floor(Date.now() / 1000)`. Before computing those values, the code rejects a request with a 400 "Missing params" error if it lacks `sessionName` or leaves `role` undefined; `userName` is read too but is not part of that check. This logic belongs to the `POST` handler that the Zoom plugin's `ui-toolkit/web` skill gives as its JWT route.

```typescript
export async function POST(request: NextRequest) {
  const { sessionName, role, userName } = await request.json();

  if (!sessionName || role === undefined) {
    return NextResponse.json({ error: 'Missing params' }, { status: 400 });
  }
```